**Reading sample `ant auth status` output**

Where did the browser sign-in put its files? Kofi, who is prototyping a bus-timetable assistant, ran `ant auth login` and wants to see what the `ant` CLI stored and what it now uses. `ant auth status` shows this. Here is example output for an OAuth sign-in under the `default` profile:

```text
Active profile:  default
Config dir:      ~/.config/anthropic
Profile config:  ~/.config/anthropic/configs/default.json
Credentials:     ~/.config/anthropic/credentials/default.json

Credentials
  (active) * Profile (user_oauth) [via active_config]       sk-ant-oat01-EXA...
...

Workspace
  (active) * Workspace                                      wrkspc_01... (Engineering)
```

The profile's settings sit in `configs/default.json`, and its credentials sit separately in `credentials/default.json`, both under the config directory (the default location depends on the operating system). The credentials row labels the source `Profile (user_oauth) [via active_config]` and shows a token beginning `sk-ant-oat01-`. The last row pairs the `wrkspc_01...` ID with the workspace's name, `Engineering` in this example. The output is a status report rather than a health check, so Kofi shouldn't script against the exit status.